A pet-sitting marketplace is closing its matching assistant, and the cleanup ticket has two lines: cancel the subscription, delete the project. The assistant runs on Claude Models on Google Cloud (Anthropic managed), with its Sealed Safety Data in the company's own bucket through customer-owned storage for Enterprise Frontier Safeguards (EFS, in beta).

Neither line takes a workspace off that bucket, so both belong at the bottom of the ticket. Above them go the steps to stop using the bucket, in order: respond to open Safety Cases and wait until they close, move every workspace off the bucket, and check with test requests that no new objects arrive. Next, stop pipelines from applying the Terraform setup file, get the Anthropic account team's confirmation that Anthropic has stopped using the bucket, and remove only Anthropic's grants. Cancellation and project deletion come after that.